**Pointing at a file does not deliver its contents**

A developer might expect that returning `file:///tmp/report.md` from a custom tool makes the Claude Agent SDK open that file. It doesn't: the SDK reads nothing from that address, and the content must be included in the result itself. A Python handler therefore puts the report body in the `text` field:

```python
return {"content": [{"type": "resource", "resource": {"uri": "file:///tmp/report.md", "mimeType": "text/markdown", "text": "# Report\n..."}}]}
```

The address sits in `resource.uri`, which serves only as an identifier for the content in the resource block.